**Capping a session at five dollars, runs included**

To hold a Claude Managed Agents session (beta) to $5, enter the amount as "500", because the value is expressed in cents. The cap has to be in place from session creation, as an existing session can't gain one. It covers any workflow runs the agent starts in the background: they pause once the limit is hit and pick up again after you raise or remove it. A run that was also paused by an interrupt doesn't resume that way. This cap is the session budget. Workflow runs aren't available on Amazon Bedrock.